An expired session, a denied permission and an excess of requests each get their own user-facing wording when a Zoom REST API call fails. The sign-in-again message belongs to Zoom error code 201, the contact-your-administrator message to code 4700, and the try-again-shortly message to code 200:

```javascript
201: 'Your session has expired. Please sign in again.',
4700: 'Permission denied. Please contact your administrator.',
200: 'Too many requests. Please try again in a few moments.'
```

These numbers are Zoom's own error codes from the response body, not HTTP statuses. The mappings appear in `getUserFriendlyError`, an example function in the partner-built Zoom plugin in anthropics/knowledge-work-plugins.